**Q: I'm fairly new to Claude Code and keep hearing about "self-hosted environments." What does self-hosted actually mean here? Where does the work physically happen?**

In a Claude Code self-hosted environment, the session runs on infrastructure that your organization owns, inside your own network. That places it close to three things Anthropic names specifically: your internal services, your toolchains, and your security controls. The alternative is Anthropic's hosted offering, where sessions run on Anthropic's infrastructure. Location is the defining difference between the two. Anthropic introduced self-hosted environments as a public beta on Aug 6, 2026, for Team and Enterprise plans, and they require a team on your side to own setup and upkeep.